Priya maintains an internal admin tool written in Rust. Her company wants one dashboard covering its add-ons, outside-tool hookups, course sign-ups and monitoring exports, and she has been assembling every URL by hand.

The Anthropic Rust SDK already groups these calls under one beta entry point, `client.beta().organization()`. Beneath it are the methods for organization plugins, plugin marketplaces, academy enrollments, connectors, connector requests, connector request blocks and telemetry destinations, and all of them call `/v1/organizations/...` endpoints. The pattern is the same throughout: each method takes its own params struct, and awaiting the call returns that method's type. Every `list` method in the group returns a `Page<T>`, where `T` is the item type.

```rust
// params: ConnectorListParams
// returns Page<BetaConnector>
client.beta().organization().connectors().list(params).await
```